Thinking, configured through the `thinking` field of a Claude Messages API request, is a stable feature on every platform that offers it: the Claude API, Amazon Bedrock, Amazon Bedrock (bedrock-runtime), Claude Platform on AWS, Claude Models on Google Cloud in both its Anthropic managed and Google managed forms, and Microsoft Foundry. The feature is eligible for ZDR (zero data retention), with the caveat that restrictions apply to Covered Models. Individual options such as `block_binding` and the `"updates"` and `"titles"` display values remain in beta.